**Q: When someone changes a filter on a dashboard, a plain `Chart.update()` is what the build-dashboard skill wants me to call, isn't it?**

No, it recommends a different form of the call for that case. For chart updates triggered by a filter change, the build-dashboard skill in the data plugin of Anthropic's knowledge-work-plugins repository advises passing `'none'` as the argument:

```javascript
// recommended for filter-triggered updates
Chart.update('none')

// instead of
Chart.update()
```

This is one of the skill's chart performance guidelines for the interactive HTML dashboards it builds. The recommendation is stated specifically for filter-triggered updates, such as those that follow a change to a dropdown or date picker.